**Questions and answers for security teams: governing Claude with existing tools**

*What did Anthropic announce, and when?*
On May 21, 2026, Anthropic introduced 28 integrations between Claude and security and compliance tools. The products concerned were Claude Enterprise and the Claude Platform, and the integrations run on the Claude Compliance API.

*What was the goal?*
Anthropic's aim was for IT and security teams to govern Claude, across its platform and its suite of products, just as they govern other applications in their stack.

*Which kinds of tools are covered?*
Compliance API integrations reach across DLP (data loss prevention), SASE (secure access service edge), data security, SIEM (security information and event management) and security operations, identity, eDiscovery, AI security posture management, and AI observability and telemetry infrastructure.

*Can a security team see logins and admin changes?*
Yes. The Compliance API provides activity events, which include user logins, admin actions and configuration changes. These events cover both Claude Enterprise and the Claude Platform, so a security team gets a unified view of how Claude is used throughout the organization.

*What does setup involve for an organization that already uses a supported platform?*
Anthropic describes it as straightforward. The organization connects and configures its Claude instance, and that enables coverage of its Claude usage.

*Where does the data appear afterward?*
By Anthropic's account, it arrives in the same dashboards and alerting workflows that the organization already relies on for everything else.